`redirectHost` is an enum attribute of `inferenceVertexWorkforceOidc`, the object that describes the OpenID Connect identity provider (IdP) for Vertex Workforce Identity sign-in in Claude Desktop on 3P. It accepts two values, `127.0.0.1` and `localhost`. Choose `localhost` only if the redirect URI registered at the IdP specifies it, as in `http://localhost:<port>/callback`.